**Q: Say I've followed the example OOMKilled runbook from the Claude Managed Agents cookbooks and worked out the right memory limit. How does it want the change shipped? I'm curious whether it lets you edit the running deployment to save time.**

It wants a pull request, and it forbids editing the running deployment. The sample runbook `managed_agents/example_data/sre/runbooks/oom.md` in Anthropic's claude-cookbooks repository states the fix for an out-of-memory kill in two sentences: "open a PR against the infra repo with the corrected limit. Do not hot-patch the live deployment." Hot-patching here means changing the live Kubernetes deployment directly. Under this runbook, the corrected memory limit goes into a pull request against the infrastructure repository instead.